Before sharing anything with his lab, a bioinformatics researcher wants to see on his own machine whether the instructions he bundled for Claude Code actually switch on when he asks a relevant question. The skill-development skill in Anthropic's plugin-dev plugin says to test plugin skills by installing the plugin locally, using the `--plugin-dir` flag:

```bash
# Test with --plugin-dir
cc --plugin-dir /path/to/plugin

# Ask questions that should trigger the skill
# Verify skill loads correctly
```

He replaces `/path/to/plugin` with the location of his plugin. Then he asks questions that should trigger the skill and verifies that it loads correctly. This exercises the `name` and `description` in the frontmatter of SKILL.md, since those fields determine when Claude will use the skill, and Claude Code loads the SKILL.md body when the skill triggers.